"The plugin holds no client data and runs no server; data flows through the third-party connectors listed in README.md." Anthropic makes this statement while defining the scope of a security policy. It says that client data is not kept in the plugin, that the plugin operates no server, and that the path for data is the set of third-party connectors named in the repository's README.md. The plugin in question is Claude for Financial Advisors, in the GitHub repository anthropics/claude-for-financial-advisors.